If Claude 4 or a later model issues fewer parallel tool calls than an application needs, a firmer system prompt is recommended. That prompt tells Claude to invoke all relevant tools simultaneously for independent operations and to prioritize parallel calls whenever possible. It gives concrete cases: 3 parallel tool calls when reading 3 files, and always running multiple read-only commands such as `ls` or `list_dir` in parallel. It ends by asking Claude to err on the side of maximizing parallel calls. These instructions are wrapped in `<use_parallel_tool_calls>` tags.